**Decision guide: which Claude for Government extension fits the request?**

Start by asking whether Claude has to reach another service or whether members need skills and commands in Claude Desktop. Reaching a service calls for a connector. Skills and commands come packaged as a plugin.

**"Claude should work with our Microsoft 365."** Use the Microsoft 365 connector, and begin outside Claude for Government. An administrator of Microsoft Entra has to register an application, approve its permissions, and send you its client ID along with the tenant ID. Both IDs go into the Microsoft 365 entry under Integrations on the Config page. Before saving, verify that Access agrees with what Entra approved. The Azure cloud setting changes from Commercial only when the Microsoft tenant is in GCC High or DoD.

**"Claude should reach a system that we run."** Use a custom connector. Select Add connector on the Connectors card, then supply a name, the address of the server, and your choice of how Claude authenticates. Discover tools asks the server for the tools it offers. When your browser has no route to the server, the fallback is to type the tool names on the following step.

**"We have skills and commands for Claude Desktop."** Use a plugin. Add plugins, on the Plugins card, accepts the plugin's file when you drop it in. Review the preview, decide how members get the plugin, and add it.

| Request | What you need in hand |
|---|---|
| Microsoft 365 | Tenant ID and client ID from Entra |
| Own system | Server address, plus tool names if discovery cannot reach the server |
| Skills and commands | The plugin's file |